**Signs in the console that risk detection is off on a self-hosted server**

If risk detection isn't running on a self-hosted Claude Managed Agents server, an agent's console page might give you no way to undo a pause: the **Resume** option is absent. Treat the absence as a hint and not as proof. Work through the same causes that keep risk detection out of the console, such as a release that doesn't include it, a database migration that hasn't been applied, or a proxy that doesn't pass `/cma-server/console/features` with the caller's `Authorization` header.